A chess-coaching app displays Claude's reasoning in a drawer under each move suggestion. Occasionally the drawer is empty although the suggestion arrived.

The app runs on Claude Sonnet 5.5 with the thinking type `between_tools` and uses server-side fallback, a beta Claude API feature (header `server-side-fallback-2026-07-01`) that retries refused requests on another model. When such a request falls back to Claude Sonnet 5, the attempt runs with this setting and returns no thinking text:

```json
{ "thinking": { "type": "disabled" } }
```

Copying `between_tools` onto the backup won't help, because a `fallbacks` entry's `thinking` can't have that type. Earlier reasoning can go missing as well. With preserved thinking, the fallback model answers without any thinking blocks that it can't read. The drawer should hide itself when a response has no thinking text.